Before her board meets, the treasurer of an arts education group wants to know what paperwork comes with taking on a fellow and which parties will be on the other side of it. Her group applied to be a Claude Corps host organization, and she would like to schedule time to review the documents. Claude Corps host organizations sign agreements with CodePath and Social Finance. The webinar "Claude Corps Cohort 2: How to Become a Host Organization" has a part on contracts and grants that covers what host organizations sign with those two organizations and when they sign it. CodePath and Social Finance present the webinar together with Anthropic. It is available on demand, so she can watch it ahead of the meeting.